A live trivia app pays extra for quicker replies from Claude Opus 4.6. Lately answers feel slower and the bill has dropped, yet the logs show no errors. The requests still send `claude-opus-4-6` with `speed: "fast"`.

That setting asks for fast mode, which runs at fast speed for premium pricing. Anthropic removed fast mode for Claude Opus 4.6 on June 29, 2026. Requests to `claude-opus-4-6` that include `speed: "fast"` still succeed, but they run at standard speed and are billed at standard rates. Because nothing fails, error monitoring gives no hint of the change.

The developer can confirm it by reading `usage.speed` in the response, a field that reports the speed used for the request. To get fast mode back, the app migrates to Claude Opus 4.8, the model Anthropic names for continued fast mode use.